Editing earlier turns is a breaking change to look for when moving Messages API code to Claude Opus 5.6, where a prefix check verifies that `system`, `tools`, and prior messages ahead of a returned thinking block are unchanged, and a failure returns a 400 error by default. Other models can hide the problem. Claude Opus 5.5 and Claude Sonnet 5.5 might accept the identical request without an error. Claude Opus 5, 4.8, 4.7, 4.6, 4.5, 4.1, and Claude Sonnet 5 never perform the check.